An edit meant to make a Claude-powered SQL helper more concise has backfired. Scores fell on the held-out questions and even on the questions the developer had been studying. His instinct is to leave the edit in and add a patch that compensates.

The Claude API skill's hill-climbing workflow (`/claude-api hillclimb`), which runs rounds of change and measurement against a fixed eval, says otherwise. The cases read while iterating form the train split, and the others form the test split. If a round regresses on train too, its change is reverted before the next round begins, and nothing further is stacked on it.

The loop depends on knowing which change produced which effect. The developer therefore undoes the conciseness edit, returns the SQL helper to its earlier state, and applies his next idea from there.